A game studio's build pipeline needs to know when an agent has finished localizing hundreds of dialogue files. The current script declares the job over when no output has appeared for some minutes.

For a dynamic workflow run in Claude Managed Agents (beta), the signal is `workflow_run.status_ended`, always the run's last status event. It carries `workflow_run_id` and `result`, a union on `type` with three shapes:

```
{"type": "completed"}
{"type": "error", "error": {"type": ..., "message": ...}}
{"type": "stopped"}
```

The pipeline switches on `result.type` first. `completed` means the workflow finished, which is no sign that the work passed. `stopped` means the agent stopped the run or the session was archived. `error` means the run couldn't finish, and only that shape has `result.error`; the event has no top-level `error` field. An unknown type counts as a run that ended some other way.